**Questions from a team that calls several Claude models**

*Our notes say extended thinking is deprecated. What exactly is it?*

It is the Claude API setting in which you choose a fixed thinking budget yourself. The request sets `thinking.type` to `"enabled"` and puts the number in `budget_tokens`, as in this Python SDK argument:

```python
thinking={"type": "enabled", "budget_tokens": 10000}
```

The setting is deprecated and exists for earlier models. Adaptive thinking (`"adaptive"`) takes its place, with `output_config.effort` controlling depth.

*Should we strip `budget_tokens` from our Claude Haiku 4.5 requests too?*

No. Claude Haiku 4.5 (`claude-haiku-4-5-20251001`) has extended thinking only, and so does Claude Opus 4.5 (`claude-opus-4-5-20251101`). Where adaptive thinking is missing, the budget is how you configure thinking. Leave it in place until those workloads move to a model that offers adaptive thinking. Claude Opus 4.5 is itself deprecated, so check its retirement date and replacement.

*One service will go from Claude Haiku 4.5 to Claude Opus 5.6. Can its budget travel with it?*

It can't. Claude Opus 5.6, like every Claude 4.7 or later model, returns a 400 error when `thinking.type` is `"enabled"`. Remove `budget_tokens`, set the type to `"adaptive"`, and pick an effort level from your own evaluations instead of translating the old budget.

*If we dislike the results on Claude Opus 5.6, can we put the budget back?*

Not on that model. A rollback means sending `"enabled"` again, which Claude 4.7 and later models refuse. Returning from adaptive thinking to a budget is possible on Claude Opus 4.6 and Claude Sonnet 4.6.